**I'm about to try `/comps` from the anthropics/financial-services repo. What happens step by step, and does it fail if I forget to type a company?**

Leaving out the company is handled. The `/comps` command in the financial-analysis plugin of anthropics/financial-services uses a company name or ticker when one is provided, and otherwise tells Claude to ask, "What company would you like to analyze?"

That exchange is the first of four workflow steps. Step 1 gathers the company information. Step 2 loads the `comps-analysis` skill to build the comparable company analysis, invoked like this:

```
skill: "comps-analysis"
```

Step 3 creates the Excel output, and Step 4 delivers the output to the user.